**Whose MCP servers does a helper use?**

The answer in Claude Managed Agents (beta) depends on how the helper came to exist, whether it serves as a subagent or runs in a workflow. A helper defined at hand-off time and left unsaved takes its MCP servers, along with its model, tools and skills, from the agent that the session runs; that is an inline agent. A helper you created beforehand and listed in the `multiagent` block keeps its own MCP servers, model, system prompt, tools and skills; that is a predefined agent.